**Appendix layout in earnings-preview-single**

The earnings-preview-single skill, which belongs to the S&P Global plugin in Anthropic's financial-services GitHub repository, ends its HTML earnings report with an appendix table that documents every claim. The skill tells Claude to group the rows under subheadings for six sections: Financials, Valuation, Estimates & Consensus, Transcript Claims, News & Analyst Commentary, and Stock Performance. The appendix is set in a smaller font size of 10-11px.